**Code review: key names in Claude Managed Agents vault and repository calls (PHP SDK)**

A pull request adds an OAuth credential to a vault, the Managed Agents container for MCP server credentials, and mounts a GitHub repository on a session. Both use beta calls under `$client->beta`. The author wrote camelCase everywhere, including array keys, and the reviewer left these comments.

**Comment 1: casing depends on position.** Named arguments are camelCase: `vaultID`, `displayName`, `sessionID`, `authorizationToken`. Keys in plain arrays like `auth` and `resources` are snake_case: `mcp_server_url`, `access_token`, `mount_path`, `authorization_token`.

**Comment 2: the credential shape.** Please call `$client->beta->vaults->credentials->create` with `vaultID`, `displayName` and `auth`. For OAuth, `auth` holds `'type' => 'mcp_oauth'`, the server address in `mcp_server_url` (such as `https://mcp.slack.com/mcp`), `access_token`, an `expires_at` timestamp like `2026-04-15T00:00:00Z`, and `refresh`.

**Comment 3: the refresh details are nested.** They belong inside `refresh`, and the client secret goes one level deeper:

```php
'refresh' => [
    'token_endpoint' => 'https://slack.com/api/oauth.v2.access',
    'client_id' => '1234567890.0987654321',
    'scope' => 'channels:read chat:write',
    'refresh_token' => 'xoxe-1-...',
    'token_endpoint_auth' => ['type' => 'client_secret_post', 'client_secret' => 'abc123...'],
],
```

**Comment 4: the repository mount.** Both styles meet in this call, with camelCase outside and snake_case inside the resource entry. For a second repository, add another `github_repository` entry with its own `url`, `mount_path` and `authorization_token`.

```php
$session = $client->beta->sessions->create(
    agent: $agent->id,
    environmentID: $environment->id,
    asyncTools: ['type' => 'enabled'],
    vaultIDs: [$vault->id],
    resources: [[
        'type' => 'github_repository',
        'url' => 'https://github.com/org/repo',
        'mount_path' => '/workspace/repo',
        'authorization_token' => 'ghp_your_github_token',
    ]],
);
```